**Seeing how an organization uses Cowork**

An administrator who wants visibility into user prompts, model responses, API requests, tool usage, and errors across the organization's Cowork sessions can have that activity exported as events. The export goes through OpenTelemetry, abbreviated OTel, and the protocol is OTel logs/events. The feature that does this is Cowork monitoring. It is offered on Team and Enterprise plans, and version 1.1.4173 of the Claude desktop app is the minimum for sessions on users' computers.